A tutoring platform on Sonnet 5.5 stores lessons as database objects, one row per message with its own fields. On each turn it loads the rows, converts them into dataclasses, runs a cleanup pass and builds a fresh request. Nobody edits history on purpose, yet earlier reasoning is dropped in some lessons.

The round trip is the likely cause. Sonnet 5.5 has preserved thinking: the Claude API recomputes the record of the conversation from what is sent and requires it to match what each `thinking` block's signature recorded. Passing history through ORM objects, dataclasses or a "normalize" pass is where interior whitespace, number formatting, key coercion and string-versus-block content shapes drift. The check tolerates only a limited set of differences.

The platform should store the `messages` array as sent and the assistant content as received, then replay those stored bytes instead of rebuilding the history from its domain model.